**I'm new to this. IT says my automatic copy ran on a Claude Desktop version before 5.11492.0. What should I clean up by hand?**

On those versions of Claude Desktop on third-party (3P), the automatic copy from an earlier third-party configuration omitted some items or brought them differently. Check these:

- Enter any missing project description again on the project's page.
- Connect a task's folder again if it isn't connected, and add a project's original folder if its folder is empty.
- Attach files to sessions again.
- Where projects or scheduled tasks appear twice, archive the unneeded projects and delete the unneeded tasks.
- Set the permission mode of each scheduled task again. Every task waits for your approvals until you do.